"When Information Is Missing" is a heading inside the Troubleshooting Guide of Anthropic's warehouse analytics skill template, the agent instructions in the appendix of the June 3, 2026 article "How Anthropic enables self-service data analytics with Claude". It is a placeholder for telling the agent what to do in four situations: missing tables, access denied, outdated docs and unknown enum values (unrecognized values in a field with a fixed set of options). The published template names the cases and does not spell out the responses:

```markdown
### When Information Is Missing
- [missing tables / access denied / outdated docs / unknown enum values → what to do]
```